Some plugin catalogs in Claude Code are populated ahead of time by an operator. Claude Code calls its plugin catalogs marketplaces, and its term for one that an operator prepared in advance is "seed-managed". The operator does this pre-population through `CLAUDE_CODE_PLUGIN_SEED_DIR`. When an error such as `Marketplace '<name>' is seed-managed (<dir>)` appears, it tells you that the named marketplace got its content through `CLAUDE_CODE_PLUGIN_SEED_DIR`.